`--profile` on the `aws` command inside an SSH `ProxyCommand` is the fix when Claude Desktop on macOS or Linux shows the AWS CLI errors `You must specify a region` or `Unable to locate credentials`. The flag names a profile from `~/.aws/config`. That profile has two requirements: it must set a region, and it must obtain credentials without any input from you, for instance through `credential_process`.